**We planned to upload PDFs to the Claude Files API and pull them back down later with the Python SDK, like a file store. That works, right?**

That plan won't work for files you upload yourself. The Files API permits downloads only of files created by the code execution tool or by skills. A user-uploaded file, such as a PDF you send with `client.files.upload`, can't be downloaded, so `client.files.download(file_id)` is no way to get it back.

Your uploads remain usable in other ways. You can reference them by `file_id` in Messages API content blocks, list them with `client.files.list()`, read their metadata with `client.files.retrieve_metadata(file_id)`, and delete them. Keep your own copy of any original that you'll need again.